At a small manufacturing firm, the operations director hears two engineers talking about letting software agents control equipment on the floor. He asks a basic question: is there a common set of rules for how an AI agent works a physical machine safely, and what kind of thing is it?

One answer is the Model Hardware Standard (MHS), which Anthropic announced as a research preview on Aug 27, 2026. Anthropic defines MHS as "a shared specification for AI agents to safely operate physical devices." The devices it addresses are lab and manufacturing devices, so the director's equipment falls in the area it is aimed at.

Three parts of the definition matter for his question. MHS is a specification, it is shared, and its stated purpose is the safe operation of physical devices by AI agents. At the announcement, access was by application.